**Does a human ever see our traffic during safety checks?**

*My manager assumes "safety monitoring" means Anthropic employees reading requests. We're on Enterprise Frontier Safeguards. True?*

Not under Enterprise Frontier Safeguards (EFS), the beta offering that gives eligible organizations Zero Data Retention. Your traffic is checked by automated safety monitoring, meaning automated systems that look for patterns of misuse across many requests, and no person sees your content at that step. Anthropic Human Review is always off with EFS, and your own team reviews any findings.

Your manager's picture comes closer for a workspace on Anthropic-managed storage, which isn't on EFS. There, if Anthropic Human Review is on, a small, specialized team at Anthropic can review what the automated monitoring finds.